SEP-986, the Model Context Protocol (MCP) proposal on tool name format created on 2025-07-16, listed four goals for standardizing allowed characters and length. Tool names would become predictable and interoperable across clients. Hierarchical and namespaced names would be possible, for example by using `/` and `.`. Both human-readable and machine-generated names would be supported. Finally, the format would avoid unnecessary restrictions that could block valid use cases. The proposal is a historical record, and the current MCP specification is authoritative.